`dispatcher.retentionDays` counts days toward the idle limit in self-hosted Claude Managed Agents on Kubernetes, and a pause can send that count back to zero. The restart happens only when the dispatcher has recorded the pause. The dispatcher checks every 5 minutes, and it makes the record only while the setting is above `0`. If no record was made, the count doesn't restart.